**Returning to a conversation after `/clear` in Claude Code**

A conversation you left by running `/clear` can be picked up again through the rewind menu, as long as you are still in the same Claude Code process and have not resumed a different session. Exiting Claude Code ends the opportunity. Run `/rewind` and look above the list of prompts for an additional item. Choosing it takes you back to the conversation from before the clear. Its label is `/resume <session-id> (previous session)`.